**Two errors, SSH and HTTPS, after a marketplace add or update**

Sometimes a Claude Code plugin marketplace, the catalog that plugins come from, fails to add or update and the output lists an `SSH` error alongside an `HTTPS` error. Only one of them needs your attention. People whose GitHub account has an SSH key registered should resolve the one marked `SSH`, and everyone else should resolve the one marked `HTTPS`. The message that goes with this pair of errors is `Fetching the marketplace from GitHub failed on both attempts`.